**Character limits for a Claude connector listing? And can I rename the URL later?**

The Listing step of the Connectors Directory developer portal collects your public-facing details, with these limits:

- Server name: up to 100 characters
- One-liner: up to 200 characters
- Description: up to 2,000 characters
- Categories: one to five

It also asks for a documentation URL, a privacy policy URL, a support contact, an icon, and the URL slug for your listing page.

As for renaming, no. The slug is permanent once the listing is published, so choose one you can keep before you publish the connector.